**Datums a drawing references but does not identify (claude-for-manufacturing)**

A drawing can refer to a datum without saying which feature it is. In the worked example of the claude-for-manufacturing geometry estimate contract, part PN-4471-B Rev 2 identifies datum A, while B and C are only referenced, so their features are assigned from the dimension scheme. The estimator sees each such datum at Gate 3, the estimator's review of the estimate. Alongside `label`, `feature` and `source_ref`, every datum entry has a required field marking the difference, `inferred` for assigned datums and `stated` for ones the drawing identifies. That field is `datums[].basis`.